**Can a BAA extend to Claude Managed Agents if an agent sticks to one small piece of it, say only the file tools?**

No. Claude Managed Agents, currently in beta, is not eligible for HIPAA, and that status applies to all of its sub-features. Using a narrow slice of the product does not change the answer.

A BAA is a HIPAA Business Associate Agreement, and Managed Agents is not currently eligible for that coverage because of its stateful design. Sessions run for a long time, resume after pauses, and keep conversation history, sandbox state, and outputs server-side. A related access rule follows the same line: using cloud or self-hosted sandboxes requires an organization that does not have HIPAA readiness enabled.